Proper Unicode support is one of five common pitfalls raised in the Windows Meeting SDK chat example of the partner-built Zoom plugin, hosted in Anthropic's knowledge-work-plugins GitHub repository. For a Windows app that handles Zoom meeting chat text, the example's guidance is to keep that text in wide-character types. The two it names are the pointer type `wchar_t*` and the standard library class `std::wstring`.

```cpp
const wchar_t* content = L"Check out this website for more info";
builder->SetContent(content);
```